**Why a Protocol Describes Unanticipated Problem Reporting**

The clinical-trial-protocol skill in Anthropic's anthropics/healthcare GitHub repository comes with an NIH/FDA clinical trial protocol template, a suggested format for Phase 2 and 3 trials. Section 8.4.2 of that template, "Unanticipated Problem Reporting", deals with what investigators are responsible for when an unanticipated problem (UP) arises. In general, a UP is an incident, experience or outcome that is unexpected, is related or possibly related to participation in the research, and suggests a greater risk of harm than was previously known. The protocol writer is asked to describe the UP reporting procedures, timeframes included.

Two federal provisions stand behind this request, as the template presents them. The first is 45 CFR 46.103(b)(5). It applies to institutions engaged in human subjects research that the Department of Health and Human Services (DHHS) conducts or supports. Such institutions must have written procedures that ensure prompt reporting of any unanticipated problem involving risks to subjects or others. The recipients are the Institutional Review Board (IRB), appropriate institutional officials, and any supporting department or agency head.

The second provision is 45 CFR 46.103(a). Where research is covered by an assurance approved for federal wide use by the Office for Human Research Protections (OHRP), these DHHS regulations require institutions to report any unanticipated problems promptly to OHRP.

The protocol itself does not have to carry every operational detail. The template directs further details to a MOP (manual of procedures) or SOP (standard operating procedure). That document should hold a description and a flow chart of when events go to regulatory groups and to oversight groups such as a DSMB (data and safety monitoring board), a safety monitoring committee or an independent safety monitor. It should also say which study staff complete and sign off on the UP report forms.